**Q: Review season is coming up and our managers always write vague feedback. Does Anthropic's HR Plugin have anything for that?**

It has the `/performance-review` slash command, which structures a performance review. Running it gives you self-assessment prompts, a manager review template and calibration prep, so there is material for the employee, the manager and the calibration stage. The HR Plugin's README also says the command helps structure feedback that is "specific, actionable, and fair."

```
/performance-review
```

You can use it with manual input alone. If you connect an HRIS through an MCP connector, the command can also use review history.